**`claudeMdExcludes` is a static list**

Claude Code's `claudeMdExcludes` setting, which prevents matching CLAUDE.md instruction files from loading, is a fixed exclusion list and not a switch to flip for each task. It suits directories you never work in. If your focus moves from one monorepo package today to a different one tomorrow, leave the exclusions unchanged and launch Claude from the directory of whichever package you are working on.